# A two-state machine for one browser turn in Python

One response from Claude can contain several calls to the browser use tool. When you handle them yourself with the beta browser toolset in the Anthropic Python SDK, the inner loop behaves like a machine with two states, stored in one boolean.

| State | `failed` | Action for the next call | Transition |
| --- | --- | --- | --- |
| Running | `False` | Execute it with `browser.tool_result(call)` | Moves to Skipping if the result has `is_error` set |
| Skipping | `True` | Append the "not executed" error result | Stays until the turn ends |

Here `browser` is the driver that operates the browser, `calls` lists the turn's `tool_use` blocks for it, and `messages` is the conversation history:

```python
NOT_EXECUTED = "Not executed: an earlier action in this turn failed."

results = []
failed = False
for call in calls:
    if failed:
        results.append(
            {
                "type": "tool_result",
                "tool_use_id": call.id,
                "toolset_name": call.toolset_name,
                "content": NOT_EXECUTED,
                "is_error": True,
            }
        )
        continue
    result = browser.tool_result(call)
    failed = bool(result.get("is_error"))
    results.append(result)
messages.append({"role": "user", "content": results})
```

No edge leads from Skipping back to Running inside a turn, which enforces the tool's rule that nothing executes after the first failure. Both states append to `results`, so each call ends up with exactly one `tool_result`. Replacing `continue` with `break` would leave the skipped calls unanswered.

The machine resets with each new response, since `failed = False` is assigned per turn. Around it, the outer loop records the complete `response.content` as an `assistant` message before any call runs, then sends executed and skipped results back as a single `user` message.